After two cost-cutting tweaks shipped in the same week, a marathon-training chat stopped getting the cheap rereads of conversation history that it used to get. One tweak changed how the reasoning was configured depending on the runner's question. The other removed old reasoning partway through a conversation.

Each tweak can break prompt caching on the Claude API, the feature that bills earlier turns, thinking included, at the model's cache read rate. First, the cache keeps matching only while the thinking settings stay the same, so changing them from one message to the next puts the hits at risk. Second, thinking block clearing, which removes thinking blocks from earlier turns, makes the cache miss from the first cleared block. To recover the hits, the developer should hold the thinking settings steady across a conversation and weigh any clearing against the misses that it causes.